**Mid-conversation system message or in-message clock**

A mid-conversation system message is a system message placed partway through a conversation, and only some Claude models accept one. Where accepted, it is the first choice for showing the model elapsed time, because the preferred form of the clock is a new message. For other models, the in-message form applies: the current time reading goes at the end of the newest user message, and every clock sent on earlier turns stays exactly as it was.